P/E, P/B and P/S are the three equity value multiples listed for trading comps (valuation against similar listed companies) in the valuation reference of the initiating-coverage skill, which belongs to the equity-research plugin in Anthropic's anthropics/financial-services repository. The reference calls P/E (Price/Earnings) the most widely used and matches it to profitable companies with a stable capital structure, such as consumer and retail businesses. It describes P/B (Price/Book) as good for financial institutions and reserves P/S (Price/Sales) for unprofitable companies.